**Welcome note for an engineer joining a multi-cloud agent team**

Hi, and welcome. Our agents run on Claude Fable 5.2, and these are the details that new people ask about in their first week.

You will see the model offered on six platforms. One is Anthropic's Claude API and another is Microsoft Foundry. Two involve AWS: Amazon Bedrock (bedrock-runtime) and Claude Platform on AWS. The last two are the Google managed and Anthropic managed versions of Claude Models on Google Cloud.

The model ID is simpler than that list suggests. Five platforms share one string and a single platform differs, so our Python helper has just one branch:

```python
def fable_model_id(on_bedrock_runtime: bool) -> str:
    if on_bedrock_runtime:
        return "global.anthropic.claude-fable-5-2"
    return "claude-fable-5-2"
```

The flag is named after Bedrock on purpose. A flag called `on_aws` would be wrong, because Claude Platform on AWS takes `claude-fable-5-2`, the same ID as the Claude API, Microsoft Foundry, and both Google Cloud versions. When someone says "we're on AWS", ask which of the two routes they mean before you pick an ID.

The other early question is about thinking. Claude Fable 5.2 uses adaptive thinking, meaning that the model chooses for itself how much to think, and on this model it is always on. Our control is the effort parameter, which steers that choice. On the Claude API, effort for Claude Fable 5.2 defaults to `high`. You may find `budget_tokens` in older code in our repository. That setting belongs to extended thinking, the manual mode on earlier models, so look to effort when you tune Claude Fable 5.2.